# Decision guide: which control actually holds in Claude Code?

Several changes in Claude Code 2.1.321 (November 9, 2026) settled who gets the final say over a session. Match your goal to the control that works.

**You want to block a tool call made by a mod.**
Use a deny rule or organization policy. Mods are extensions loaded into Claude Code, and the calls they make themselves through `$.tool.call` and `$.mcp.call` were changed to produce no permission prompt. Your own ask rules won't trigger one, and none appears in `dontAsk` mode or `-p` runs. Deny rules and organization policy are still enforced.

**You want to govern browser tools in the Claude desktop app's Code tab.**
Use your organization's Claude in Chrome policy. Claude in Chrome tools supplied by an app running Claude Code, such as that Code tab, were brought under it.

**You want to rewrite a user's answer or a plan in a Cowork cloud session.**
A PostToolUse hook, which runs after a tool call, can't do it. In Cowork cloud sessions such a hook lost the ability to replace the answer to AskUserQuestion or the plan in ExitPlanMode's result. Claude reads the original answer and the original plan.

**You want a Remote Control session to work in a particular folder.**
Decide this when the session starts. Remote Control sessions were changed to remain in their starting folder, and a client connected to one can no longer move it elsewhere.